In Anthropic's Python SDK, the `count_tokens` method sits on `client.messages` and returns the number of input tokens in a request before that request is sent to Claude. A basic call passes `model`, `system` and `messages`:

```python
client = anthropic.Anthropic()

response = client.messages.count_tokens(
    model="claude-opus-5-6",
    system="You are a scientist",
    messages=[{"role": "user", "content": "Hello, Claude"}],
)

print(response.json())
```

With `claude-opus-5-6`, the printed output is `{ "input_tokens": 14 }`. That value is an estimate and might be slightly different from the input tokens used when the message is created.